Before letting the sales staff link the company's job records to an AI assistant, the operations manager at a roofing business asks a simple question: will the assistant see more than each employee can already see?

The listing for Trussi AI, the plugin that connects the Trussi roofing CRM to Claude, says it will not. According to the listing, sign-in uses OAuth 2.0 with PKCE, and "Claude only sees data your account already allows." It states that every request is account-scoped and capability-checked, exactly as in the Trussi app. It also says that read and write are separate scopes, meaning separate grants of access, which the user approves when connecting. These are the developer's claims; the listing also notes that Anthropic cannot verify that third-party tools will work as intended.